Reply.io MCP for Claude, a Claude marketplace plugin for running Reply.io outreach, uses the person's own Reply account for access. The user signs in with that account, and Claude then works with the same data the user already has access to. The connection lets the user handle outreach without opening the Reply.io dashboard.